**Q: I ran Claude's tool calls sequentially, so shouldn't the history show one user message per result?**

No. How you executed the calls has no effect on the format. After an assistant turn with several `tool_use` blocks, the Claude API expects the next user message to hold one `tool_result` for each of those blocks, all together. If that message also has text, every `tool_result` block comes before it.

For a turn with two calls, the user message's content holds both results:

```json
[
  {"type": "tool_result", "tool_use_id": "toolu_01", "content": "2:30 PM PST"},
  {"type": "tool_result", "tool_use_id": "toolu_02", "content": "5:30 PM EST"}
]
```

These two rules, a single message and no text ahead of the results, are what keep parallel tool use (several calls in one response) working as the conversation continues.